**The Porkbun Plugin for Claude: What It Is and What It Covers**

Porkbun's plugin in the Claude marketplace is the official Porkbun MCP server. An MCP (Model Context Protocol) server presents an outside service to an AI agent as a set of tools that the agent can call. This server takes the Porkbun v3 API and exposes it as native tools for AI agents, so a user can handle Porkbun tasks from an assistant.

The marketplace listing summarizes the plugin's reach in one line: "Register and manage domains, DNS, DNSSEC, SSL, email forwarding, the marketplace, static hosting, and webhooks through the official Porkbun API." The marketplace named in that line is Porkbun's, not the Claude marketplace where the plugin is listed.

The work that an assistant can do through the server falls into a few groups. For the domains themselves, it can register, renew and transfer them. For the Domain Name System, it can manage both DNS records and DNSSEC (DNS Security Extensions) records. It can retrieve SSL bundles. It can also configure four kinds of domain settings: nameservers, glue records, URL forwarding and domain contacts.

Two further capabilities go beyond names and records. The assistant can provision and deploy Secure Static Hosting, which is Porkbun's static hosting product. It can also subscribe to signed webhooks, a webhook being a notification that a service sends out when an event occurs.